**Q: Which label flags a critical issue in an MCP SDK repo?**

`P0`. In Model Context Protocol (MCP) SDK repositories, it is the priority label that means critical, and it covers two kinds of problem: core functionality failures and high-severity security issues. The other priority labels are `P1`, `P2` and `P3`, and any of the four is applied only when the issue is actionable.

The label has consequences for the SDK's tier, the level of support that an MCP SDK is assigned. A "critical bug" in the tier requirements means a `P0` issue, and resolution time runs from the `P0` label to close. Tier 1 SDKs must resolve such issues within 7 days and Tier 2 SDKs within two weeks, while Tier 3 has no requirement.